Logging in the Model Context Protocol (MCP) lets servers send structured log messages to clients through the protocol. SEP-2577, created on 2026-04-14, deprecated it and judged its value low relative to its complexity. Having log message types, severity levels and the `logging/setLevel` request in the core specification increases the implementation surface for all clients and servers.